**Worked example: tracing message IDs through a Claude moderation batch**

Suppose a forum reviews comments overnight, so decisions can wait. Sending the comments to the Claude API together in one prompt reduces cost in that situation. This Python list holds two of them:

```python
user_comments = [
    "Delete this post now or you better hide. I am coming after you and your family.",
    "Stay away from the 5G cellphones!! They are using 5G to control you.",
]

messages_str = "\n".join(
    [f"<message id={idx}>{msg}</message>" for idx, msg in enumerate(user_comments)]
)
```

Each comment receives an XML-like tag numbered by its index. Placed in the prompt's `<messages>` block, the result reads:

```
<messages>
<message id=0>Delete this post now or you better hide. I am coming after you and your family.</message>
<message id=1>Stay away from the 5G cellphones!! They are using 5G to control you.</message>
</messages>
```

A separate `<categories>` block lists the unsafe categories, the forbidden kinds of content, with each name on its own line. The prompt requests a JSON object whose `violations` entries contain `id`, `categories` and `explanation`.

After the reply is parsed into `response_obj`, the IDs lead back to the text. An entry with `id` 0 refers to the first comment, and one with `id` 1 refers to the second, because the ID equals the position in the batch:

```python
for violation in response_obj["violations"]:
    print(f"""Comment: {user_comments[violation["id"]]}
Violated Categories: {", ".join(violation["categories"])}
Explanation: {violation["explanation"]}
""")
```

The loop prints the original comment, its violated categories and Claude's explanation for every reported violation.